The `creating-financial-models` skill, a custom Claude skill in Anthropic's claude-cookbooks repository, names five valuation principles among its best practices. It calls for using multiple valuation methods for triangulation and for applying appropriate risk adjustments. It also calls for considering market comparables, validating results against trading multiples, and documenting key assumptions clearly.